**Q: I've integrated plenty of APIs over the years. What does an MCP server give me that calling the API directly doesn't?**

It gives you the tool definitions. For Claude to use a service, it needs tools, each made of a schema and a function. If your application calls the service's API directly, you author those tool definitions on your own. An MCP server, built on Model Context Protocol (MCP), arrives with the tool schemas and functions already defined for you. With GitHub, for instance, going direct means writing something like `get_repos` yourself, while a GitHub MCP Server already contains tools like it. MCP saves you that implementation work.